**Which event types should my Python client handle for a Claude Managed Agents session with a custom tool, and when do I stop reading?**

Handle three: `agent.message`, `agent.custom_tool_use` and `session.status_idle`. In Claude Managed Agents (beta), open the stream first and send the `user.message` inside it.

```python
with client.beta.sessions.events.stream(session.id) as stream:
    client.beta.sessions.events.send(
        session.id,
        events=[{"type": "user.message",
                 "content": [{"type": "text", "text": "What's the weather in Tokyo?"}]}],
    )
    for event in stream:
        match event.type:
            case "agent.message":
                print("".join(block.text for block in event.content if block.type == "text"))
            case "agent.custom_tool_use":
                result = get_weather(**event.input)
                client.beta.sessions.events.send(
                    session.id,
                    events=[{"type": "user.custom_tool_result",
                             "custom_tool_use_id": event.id,
                             "content": [{"type": "text", "text": result}]}],
                )
            case "session.status_idle":
                if event.stop_reason and event.stop_reason.type == "end_turn":
                    break
```

Here `get_weather` is your own function. Message text is assembled only from blocks of type `"text"`. The loop exits on an idle event only when a stop reason is present and its type is `"end_turn"`.